**Why a sandbox-blocked site is permitted across all projects**

A site approved once while working in one project can turn out to be permitted in the same person's other Claude Code projects too. The reason is a change from release 2.1.359 of January 5, 2027, which started writing the approval to user settings so that it holds in every project. The approval in question is the "always allow" answer given for a site that the sandbox blocked.